**Is it enough to show the customer's company name next to our Linked billing button, or is there something on Claude's side they should look at too?**

Both sides need a look, because a link joins two accounts. The first is the customer's account in your product, and you're responsible for displaying it beside the button. The second is the Claude account that the person uses to approve, which the approval page displays. Your product should ask them to check that account before they approve. The prompt matters because the code exchange response in Linked billing, a beta feature of Claude Platform OAuth, doesn't say which organization the customer linked. Add both pieces of text before real customers begin linking.